**Troubleshooting: a C# Claude API program does not compile**

Three compile failures in a `Program.cs` that uses the Anthropic C# SDK have simple, known causes.

**Symptom: `CS1024: Preprocessor directive expected`**

Check the top of the file for either of these lines:

```csharp
#!/usr/bin/env dotnet
#:package Anthropic@*
```

Both belong to .NET file-based-app syntax. When the file is compiled through an existing `.csproj`, each one triggers CS1024. Delete them. The package reference comes from the project instead: the standard sequence of `dotnet new console`, `dotnet add package Anthropic`, editing `Program.cs` and `dotnet run` gives you the `.csproj` and the reference.

**Symptom: CS8803, top-level statements must precede type declarations**

A `record`, `class` or `struct` has been declared too early. For instance, a record placed above `var client = new AnthropicClient()` stops the build. Move every type definition to the end of the file, below the final top-level statement.

**Symptom: `await foreach` over `client.Models.List()` is rejected**

The call `client.Models.List()` returns a `Task<ModelListPage>`, and that task is not directly async-enumerable. Await it to get the page, then loop over the page's contents:

```csharp
var page = await client.Models.List();
foreach (var m in page.Items)
{
    Console.WriteLine(m);
}
```

After this fix the code builds, but note its scope. `Items` contains a single page of results. If the goal is every page, replace the loop with `await foreach (var m in page.Paginate()) {...}`, which is called on the awaited page and not on the task.